**`model`, `workspace` and `cost` in the Claude Code status line JSON**

`model`, `workspace` and `cost` are objects that group related values in the JSON that Claude Code sends to a status line script on stdin. `model` has `id` and `display_name`. `workspace` has `current_dir`, `project_dir`, `added_dirs`, `git_worktree` and `repo`, which itself holds `host`, `owner` and `name`; `git_worktree` and `repo` can be absent. `cost` has `total_cost_usd`, `total_duration_ms`, `total_api_duration_ms`, `total_lines_added` and `total_lines_removed`. The cost figure is an estimate and may differ from the actual bill.

```json
"model": {
  "id": "claude-opus-5-5",
  "display_name": "Opus"
}
```